**Registering a customer's EFS key via Admin API: anything beyond the usual external key flow?**

One extra field and one step to hold off on. For Enterprise Frontier Safeguards (EFS) on Claude Platform, create and validate the external key as usual, and also set the customer's user profile ID. The field name depends on the SDK language:

| Language | Field |
| --- | --- |
| Default name | `user_profile_id` |
| Java | `userProfileId` |
| PHP | `userProfileID` |
| C#, Go | `UserProfileID` |

Then stop before the attach step. You supply the key later, in `external_key_id`, when you create the workspace linked to that customer. While EFS is in beta, talk to your Anthropic account team before registering the key.